A nonprofit's data volunteer keeps getting Python snippets from an AI model, then has to paste them into her own setup to see whether they produce the chart she needs. She wants the model to run the code and hand back the results.

The code execution tool on the Anthropic API, announced in beta on May 22, 2025 alongside Claude Opus 4 and Sonnet 4, gives Claude the ability to run Python code in a sandboxed environment. The output is computational results and data visualizations. Anthropic describes the tool as transforming Claude from a code-writing assistant into a data analyst, one that can iterate on visualizations, clean datasets and derive insights directly within API calls. In an application built with the tool, the code for the volunteer's chart would run inside the API call instead of on her machine.